**`output-300k-2026-03-24`: what does this header do and which models accept it?**

It's a beta header for the Message Batches API that raises the output limit to as many as 300k tokens. These models support it:

- Claude Opus 5.5, Claude Opus 5, Claude Opus 4.8, Claude Opus 4.7, Claude Opus 4.6
- Claude Sonnet 5.5, Claude Sonnet 5, Claude Sonnet 4.6
- Claude Haiku 5.5

Claude Fable 5.2 is absent from that list, and so are Claude Opus 5.6 and Claude Sonnet 5.6. The 300k allowance is tied to batch requests. On the synchronous Messages API, the maximum output is 128K tokens for Fable 5.2, Opus 5.6, Sonnet 5.6, and Haiku 5.5.